**If a recurring job calls `renew-cert` on our MCP tunnel, won't it churn out a new certificate every single run?**

Not if you add `--renew-before=720h`. With that flag, the setup component's `renew-cert` command does nothing as long as the server certificate has more than 30 days of validity remaining (720 hours is 30 days). That no-op behavior is what makes it safe to put on a fixed schedule.

```bash
docker compose run --rm setup renew-cert --output=dir:/data --renew-before=720h
```

Have the job run from inside the `mcp-tunnel/` deployment directory. This applies to Docker Compose deployments of MCP tunnels on Claude Platform (research preview) that use programmatic access; the manual flow has no `setup` service to call.